Multistep web research and complex information retrieval are the skills that benchmarks such as DeepSearchQA and BrowseComp examine. On agentic search tests of this kind, one addition to basic search tools cut input tokens by 24 percent and lifted performance 11 percent on average. The addition was programmatic tool calling, the Claude API feature that lets Claude run tool calls from code it writes.